**Q: I assume the `wix-stores-cro-experiments` skill is just for product pages. I need to test a signup form, so it's no use to me, correct?**

That assumption is too narrow. The skill belongs to the WiX Stores Sales & CRO - Automations.app plugin, and its Claude marketplace listing says it creates a measurable conversion experiment around an observed Wix Stores product page, gallery, offer, or signup. A signup is therefore within its stated scope. CRO stands for conversion rate optimization. The listing names three uses for the skill: Wix Stores change plans, analytics guardrails, and mobile merchandising. The word "observed" applies to all four targets, so the experiment is built around something observed in the store.